**Scopes for creating, reading, changing and removing Zoom video channels**

To create a channel in Zoom Video Management, the granular OAuth scope listed is `video_mgmt:write:channel`. Reading is split in two: fetching one channel's details uses `video_mgmt:read:channel`, while listing channels uses `video_mgmt:read:list_channels`. Changing a channel through Update channel takes `video_mgmt:update:channel`, and removing one through Delete channel takes `video_mgmt:delete:channel`. All five also have a variant ending in `:admin`. These mappings make up most of the Channels table in the granular scopes reference of the Zoom plugin's oauth skill, kept in anthropics/knowledge-work-plugins.